If you need the Claude Console screen for archiving a tunnel, enter `platform.claude.com/workspaces/default/resources/mcp-tunnels` in the browser. After arriving, check the sidebar workspace picker, since each tunnel belongs to one workspace and you must select the one holding yours. Keep in mind that an archived tunnel stops taking connections at once and for good. The screen at that address is the MCP tunnels page, part of a Claude Platform research preview for reaching private MCP servers, which requires an access request.